# Glossary for restoring a self-hosted Claude Managed Agents database

**Access.** Granted on request through the Anthropic account team. Members of a Claude Console organization that already has it sign in and switch to that organization.

**`/workspace`.** A session's files. Sessions newer than the backup, and sessions archived again after the restore, lose them once sandboxes start, so copy them beforehand.

**Workspace retention.** `CMA_SANDBOX_WORKSPACE_KEEP` in `.env` on Docker Compose, or `dispatcher.retentionDays` in each sandbox values file on Kubernetes, where `0` is the default. Before sandboxes start, set it to `0` in the files of the release you're starting, adding the line if it is absent. Otherwise idle sessions can lose `/workspace` at the start.

**Noted value.** The usual retention value, recorded before you write `0`. In a rollback, read it from the newer release's `.env` or with `helm get values <release> --namespace <namespace>` for each sandbox chart release. If you can't find it, note `0` unless you're sure that nobody set one.

**Temporary `0`.** A zero left by a pause, a rollback or a restore. Note the value that preceded it.

**Usual limit.** The period that must pass after the restore before the noted value returns. Some older releases also require waiting for the next upgrade. Reset the idle time of sessions you unpaused first, since sessions idle for longer lose `/workspace`.

**`_upgraded`.** The name ending of the database that still holds what clients wrote after the backup. Drop it when you no longer need that data.

**`cma-server files audit`.** The command that Files API users run to list files whose contents are gone.

**Scheduled deployments.** If you paused any, ask their creators to unpause those they still want.